Autocomplete in a real-estate listing editor has to feel instant. The developer, using Claude Haiku 5.5, never asked for any reasoning step, yet the model is thinking before it answers. A first fix turns thinking off while pushing the work level to the top "for quality", and that combination is not accepted.

On Claude Haiku 5.5, adaptive thinking is the only thinking mode, and it runs by default. The `effort` parameter, which sets how much work the model puts in, ranges from `low` through `max` and defaults to `medium`.

Thinking can be switched off:

```
thinking: {type: "disabled"}
```

Claude Haiku 5.5 accepts this only when effort is `high` or below. For autocomplete, the developer pairs it with `low`, the default `medium`, or `high`. A request at `max` has to leave adaptive thinking on.